**Q: Does the Anthropic PHP package do semantic versioning properly, or is there fine print I should know before setting a version range?**

It follows SemVer (semantic versioning) conventions, with one stated rule about what counts as breaking. The Anthropic PHP SDK treats improvements to its PHPDoc type definitions as non-breaking changes. PHPDoc types are the annotations written in doc comments, and they are non-runtime: they describe the code rather than execute with it.

In practice, a release can ship improved PHPDoc types without that counting as a breaking change. When you set a version range for `anthropic-ai/sdk`, allow for those annotations to improve between releases inside the range.